**`claude_code_self_hosted_runner_session_idle_seconds` joined to cost**

`claude_code_self_hosted_runner_session_idle_seconds` is a metric from the Claude Code self-hosted runner (public beta on Team and Enterprise plans) that can be joined to Claude Code's cost metric to show what idle sessions have cost. The join key is `ccr_session_id`. Since the runner's metric lacks that label, the query creates it with `label_replace`:

```text
sum by (ccr_session_id) (claude_code_cost_usage_total)
and on (ccr_session_id)
label_replace(
  claude_code_self_hosted_runner_session_idle_seconds > 600,
  "ccr_session_id", "cse_$1", "session_id", "session_(.*)"
)
```